**Q: Our SSH host uses a `processWrapper` launcher. Can it start a newer Claude Code release without failing Claude Desktop's version check?**

Within limits, yes. For third-party deployments, where Claude Desktop is deployed with a third-party provider, v18.35363.2 (2026-12-04) changed the version check for an SSH host's `processWrapper` launcher. From that release, the launcher could start a later Claude Code release, subject to two conditions:

1. The later release is within 30 patches.
2. The launcher passes the environment and every argument on.

Review your launcher against the second condition, since one that drops an argument or doesn't pass the environment on doesn't meet it. The allowance was stated for later releases; the release didn't describe one for earlier versions.